An inventory-forecast explainer for grocery chains needs each Claude call attributed to the chain it was made for. The Python developer was about to assemble raw HTTP requests by hand just to attach an identifier.

The SDK handles it. Under Enterprise Frontier Safeguards (EFS; beta, Preview on Google Cloud) on Claude Models on Google Cloud (Google managed), each end customer has a user profile, and its ID travels in the `anthropic-user-profile-id` header. The SDK sets that header from the `user_profile_id` parameter. After installing the SDK's Google Cloud support:

```python
from anthropic import AnthropicVertex

client = AnthropicVertex(project_id="my-project", region="us")

message = client.messages.create(
    model="claude-fable-5-2",
    max_tokens=256,
    messages=[{"role": "user", "content": "Why did milk demand rise?"}],
    user_profile_id="uprof_011CZkZCu8hGbp5mYRQgUmz9",
)

print(message)
```

The region must be one where the platform saved a bucket, which is the Cloud Storage location that EFS uses for retained prompts and responses.